Credential options such as `option.WithAuthToken` work per request in the Anthropic Go SDK v2 (Claude API version `2026-10-21`). One of them passed on a call replaces the client's credential for that request:

```go
client.Messages.New(ctx, params, option.WithAuthToken(token))
```

A client built with an API key sends the token on this call in place of the key, so `option.WithHeaderDel("X-Api-Key")` is no longer needed beside the option.